Priya runs a provisioning script that lets her team's build jobs act as a service account in the company's Anthropic organization. One run fails with HTTP 403, and her log prints only the status number, so she cannot tell which error she hit.

Her script calls Create Federation Rule, a beta endpoint of the Claude API at `POST /v1/organizations/federation_rules`. A federation rule binds an external OIDC identity to Anthropic and mints OAuth access tokens for a target service account. This endpoint has its own error code, `sandbox_egress_restricted`, which is returned with HTTP status 403.

Priya changes the script to log the response body and read `error.details.error_code`. If the value there is `sandbox_egress_restricted`, she has the endpoint-specific error. The status alone does not settle it, because the endpoint can also return the Claude API's general HTTP errors.